**Timeline: one run of the openshell-policy demo**

The openshell-policy quickstart lives in `managed-agents/self-hosted-sandboxes/openshell-policy` of the GitHub repository anthropics/claude-quickstarts. It holds each agent's NVIDIA OpenShell sandbox to a signed ceiling, a file stating the most network access that kind of agent may ever hold. With the dispatcher, reviewer and audit collector running, `make demo` proceeds as follows.

1. **First block.** The first session's agent cannot reach `example.com` and proposes a read-only rule for curl. The rule fits inside the ceiling, and the reviewer prints a line ending `approved (within_ceiling)`.
2. **Second block.** The agent is stopped at `api.github.com` and proposes another rule. The reviewer rejects it, with the prover's counterexample as the reason, on a line ending `rejected (outside_ceiling)`.
3. **Promotion.** Since the session used the example.com grant, `agentpolicy promote` prints it as a diff of the profile's `policy.yaml`. The script applies the diff, standing in for the person who would read it.
4. **Second session.** It reads example.com without proposing anything.
5. **Shrink.** `agentpolicy shrink` shows which starting grants would be removed for disuse. With too little evidence for its window it refuses, since missing evidence is not evidence of disuse.

Afterwards, `make status` and `state/ledger.jsonl` show every decision, grant, promotion, shrink and stop. Connections that OpenShell refused are in `state/denied/`, up to 5 MB a session. Tool calls are not in these files; the session's own event stream has them, joined by session id.

**Teardown.** Stop the three services with Ctrl-C, then run:

```sh
openshell sandbox list --selector app=openshell-policy --names | while read -r name; do openshell sandbox delete "$name"; done
rm -rf state/demo state/ocsf state/denied state/audit state/ledger.jsonl state/environments.yaml
```

The agents and environments that `make apply` created remain in the workspace until they are archived in the Console.